An IT technician at a college is asked for a dashboard that shows numbers on stored meeting files, with a button to remove a meeting's files. He looks for plain, unsuffixed permission names for these Zoom Meeting archiving calls and finds none. In the granular scopes reference of the partner-built Zoom plugin, in Anthropic's knowledge-work-plugins repository, three archiving endpoints are listed only with a granular OAuth scope (a per-endpoint permission name) that ends in `:admin`:

```
archiving:read:archived_file_statistics:admin
archiving:delete:archived_files:admin
meeting:read:local_archiving_token:admin
```

The first is for getting archived file statistics, the second for deleting a meeting's archived files, and the third for getting a meeting's archive token for local archiving. His dashboard maps to the first two. The token scope starts with `meeting` rather than `archiving`, so searching the file for the `archiving` prefix would miss it.